**Q: I'm new to this and I want users to see proper pickers and forms inside the chat. What kind of MCP server does the build-mcp-server skill suggest, and does it matter whether my backend is in the cloud or on the desktop?**

It matters for packaging. Anthropic's build-mcp-server skill calls a server with interactive widgets rendered in chat an MCP app, and its decision matrix lists two cases. For a SaaS API that needs rich forms or pickers, it recommends a remote MCP app. For a local desktop app that needs in-chat UI, it recommends an MCP app packaged as MCPB, a local server bundled with its runtime so users don't need Node or Python installed. Both cases use one tool per action, a pattern the skill says suits widgets because each widget binds naturally to one tool.